A freelance developer maintains chatbots for a bakery, a climbing gym and a bookshop. The bakery buys Claude directly, the gym goes through AWS and the bookshop through Google Cloud. All three want activity recording started, and she expects three unrelated procedures.

They share one control: the **Compliance API** toggle on the Claude Console Compliance page, `platform.claude.com/data-controls/compliance`. The prerequisites differ.

- **Standalone Claude Console organization (bakery):** an organization admin turns it on, and the change takes effect immediately.
- **Claude Platform on AWS (gym):** the person needs the Admin role, and their IAM principal needs the `UpdateComplianceSettings` action on `Resource: "*"`.
- **Claude Models on Google Cloud (Anthropic managed) (bookshop):** the person needs the `roles/claude.admin` IAM role and opens the Claude Console from the Google Cloud console.